# Glossary: Reading the Claude Fable 5.1 Spec Sheet

Each term below is defined and paired with its value for Claude Fable 5.1 on Claude Platform.

**Adaptive thinking.** A mode in which the model itself decides how much to think. On Claude Fable 5.1 it is always on, and no other thinking mode exists.

**Context window.** The token capacity the model works within, which is 1M tokens for Claude Fable 5.1. The current Claude tokenizer, which arrived with Claude Opus 4.7, fits roughly 555k words or 2.5M Unicode characters into that many tokens. Models that predate this tokenizer fit about 750k words into 1M tokens, so older rules of thumb overstate the room available.

**Effort.** The `effort` parameter steers how deep adaptive thinking goes. When a Claude API request to Claude Fable 5.1 leaves it unset, the value is `high`.

**Extended thinking.** The manual mode, controlled by `budget_tokens`, found on earlier models. It is not how thinking is controlled on Claude Fable 5.1, where `effort` does the steering.

**Input → output.** The kinds of content that go in and come out. Claude Fable 5.1 reads text and images, and it writes text.

**Max output.** The ceiling on generated tokens, 128K for Claude Fable 5.1. The figure describes the synchronous Messages API.

**Reliable knowledge cutoff.** The date through which a model's knowledge is most extensive and reliable. For Claude Fable 5.1 it is June 2026.

**Training data cutoff.** A separately reported date, which for Claude Fable 5.1 is also June 2026. Both cutoffs fall before the model's release on September 1, 2026.